**Moving from a Claude conversation into an artifact and back to its header**

To get into an artifact without a mouse, Tab to it in the conversation and open it with Return on a Mac or Enter on Windows. Further presses of Tab cross the buttons in the panel's header and continue into the artifact itself, while Shift+Tab reverses from the artifact to the header. One known gap is a web page artifact with no links or buttons, which Tab skips. These keys apply to all artifacts shown in the current panel beside the conversation, and they are the artifact panel shortcuts.